A bioinformatician setting up a design workflow expects to see scores from the well-known clumping and solubility programs, but finds only a simple count of hydrophobic stretches.

The binder-gauntlet back-tests page in Anthropic's anthropics/life-sciences repository explains the gap. It did not run the dedicated aggregation and solubility predictors Aggrescan3D, NetSolP, CamSol and TANGO, because they carry terms a customer must check before sending proprietary sequences. CamSol is a web server whose terms exclude them, and TANGO carries an academic licence. T-cell epitope load, which NetMHCIIpan would give, was also not computed; that tool has an academic licence.

In the meantime the sequence-window heuristic stands in: mean hydropathy over 7-residue windows. It does so until the predictors are listed in the user's `TOOLS.md`, the file that tells Claude how to call each tool on the machine. She can check each tool's terms, then add it there.